**I can make keys in the Claude Console just fine, but it won't let me tie one to our team's service account. I'm not an admin, though I thought anyone who can create keys could do this. Bug?**

No, this is the intended rule. In the dialog for creating a Developer API key (the secret that lets code call the Claude API), the **Linked account** setting decides who the key acts as. Picking a service account there is limited to organization admins, which makes them the only people who can create a service account key through that dialog. Being allowed to create keys in general isn't enough. Ask an organization admin to create the service account key for your team.